**Q: New admin here. What do I click to get Google Calendar into Claude Tag with a normal Google login, and which scopes do I tick?**

Open **Organization settings > Claude Tag > Claude's connectors**, click **Add**, and select **Google Calendar** (or **Google Drive** or **Gmail**). You won't tick any scopes, because this connect form has none to choose; it lists the Google hosts that the connector can reach.

Click **Sign in with Google Calendar** (the other entries show **Sign in with Google Drive** and **Sign in with Gmail**) and approve the Google consent screen, which saves the credential. Sign in with a dedicated Google account, not your own, since the connector is shared. The first credential added for a service from this tab is on in every workspace and channel as soon as it's saved.